Before an offer goes to a new finance director, a startup's employment counsel wants a read-through of the letter itself for gaps. Step 5 of the hiring-review skill, in Anthropic's employment-legal plugin (repository anthropics/claude-for-legal), gives Claude a checklist for that read.

For US hires only, at-will language, which allows termination by either party without cause or notice, should be present and not undermined elsewhere in the letter. Contingencies should be clear: the background check, the reference, and the I-9 if the hire is in the US or right-to-work verification for the applicable jurisdiction. The start date, title, salary and reporting structure should be stated. Any equity terms should be consistent with the plan. Finally, there should be an integration clause, so that the letter is the whole deal. The skill reviews the letter; it does not draft it.